**Q: Since grow-pipeline bundles several skills together, I assume I approve once at the start and it runs through to the end. Correct?**

No. The `grow-pipeline` skill in Anthropic's Small Business plugin puts an owner approval at every handoff. It runs a four-step chain:

1. A web-native market read for context.
2. The `lead-finder` skill for the prospect list.
3. The `outreach-composer` skill for the copy.
4. The `crm-autopilot` skill for the record.

Each chained skill keeps its own gates, meaning the points where it stops for the owner's say-so, and `grow-pipeline` does not loosen any of them. The skill treats the list, the copy, the send and the CRM write as four separate decisions, so a yes to one is not a yes to the chain.